**I'm new to Node. In the Zoom plugin's webhook server, I gather the secret goes in a `.env` file and the app won't start without it. Is that right?**

Yes. The Express.js webhook server example in the partner-built Zoom plugin (`anthropics/knowledge-work-plugins`) keeps three settings in a `.env` file: `ZOOM_WEBHOOK_SECRET`, `PORT=3000` and `NODE_ENV=production`.

```bash
# .env
ZOOM_WEBHOOK_SECRET=your_webhook_secret_token_here
PORT=3000
NODE_ENV=production
```

The server loads that file with `require('dotenv').config()`, reads the secret from `process.env`, and throws an error at startup when `ZOOM_WEBHOOK_SECRET` is missing:

```javascript
require('dotenv').config();

const WEBHOOK_SECRET_TOKEN = process.env.ZOOM_WEBHOOK_SECRET;

if (!WEBHOOK_SECRET_TOKEN) {
  throw new Error('ZOOM_WEBHOOK_SECRET environment variable is required');
}
```

The value is the webhook secret token from your Zoom app's Feature page.